**At what point does each part of an Agent Skill get loaded into Claude's context? All at once?**

No, it happens in stages, an approach called progressive disclosure. Claude brings in a Skill's information as it is needed and avoids consuming context upfront. Skills are directories on a filesystem, and that architecture is what allows staged loading.

A Skill can hold three types of content, each with its own timing:

- **Metadata** (`name` and `description` from the YAML frontmatter) is always loaded, at startup.
- **Instructions** (the body of `SKILL.md`) load when the Skill is triggered.
- **Resources and code** (bundled files) load as needed. Reference files enter context when Claude reads them, and scripts run through bash with only their output entering context.